**Q: The last lines of our Claude API cost report name an eval as a prerequisite. Which command handles that?**

Run `/claude-api build-eval` if you want a fuller eval than the basic one. An eval is the test that tells you whether the pass rate holds after a change. The cost-optimization workflow (`/claude-api cost-optimize`) includes a minimal eval recipe in its validation step, and `build-eval` is the command its report names for projects that want more than that recipe offers.

The prerequisite appears because tradeoff levers, such as lower `effort` or a different model, exchange cost for intelligence, and a tradeoff that still needs an eval is left as a proposal. Once the eval exists, the workflow's validation step can measure your shortlist against it.